**Serving end customers who don't use Enterprise Frontier Safeguards on Amazon Bedrock**

Enterprise Frontier Safeguards (EFS) keeps retained prompts and responses in storage that the customer controls. A platform is a company that serves Claude to its own customers, called end customers, and an EFS platform on Amazon Bedrock may have some end customers who don't use EFS. These steps cover that group.

1. Skip the project. An end customer who uses EFS is isolated in their own Bedrock project, but one without EFS needs no project at all.
2. Create a user profile, which is the record that identifies the end customer to Anthropic. Leave out the attestation when you create it.
3. Put only the user profile ID on their requests, with no project ID alongside it.
4. Check which models the end customer will call. For Claude Fable models or Claude Opus 5.6, your AWS account's retention mode has to be `aws_review`. Set it with the AWS CLI:

```bash
aws bedrock put-account-data-retention --mode aws_review --region us-east-1
```

5. Run that command again for every other Region that you use, changing the `--region` value each time. The setting belongs to your account, but it applies one Region at a time.

Tell these end customers where their data goes. If their requests are retained, Amazon is the party that stores them and reviews them.